**`last_id` and `first_id` as cursors in List API Keys**

`last_id` and `first_id` are response fields of the Claude API's beta List API Keys endpoint, `GET /v1/organizations/api_keys`, holding the last and first IDs in the `data` list. Each pairs with a query parameter. `last_id` goes into `after_id` to request the next page, and `first_id` goes into `before_id` to request the previous page. Here `$LAST_ID` holds the `last_id` from an earlier response:

```bash
curl "https://api.anthropic.com/v1/organizations/api_keys?after_id=$LAST_ID" \
    -H 'anthropic-version: 2026-10-21' \
    -H "Authorization: Bearer $ANTHROPIC_API_KEY"
```